**Our Claude Desktop logs show a deprecation warning about gateway auth. We set `inferenceGatewayAuthScheme` to `"sso"`. Is sign-in broken now?**

The warning itself doesn't mean a failure. Claude Desktop v1.12603.1 (2026-06-11) deprecated the `"sso"` value of the `inferenceGatewayAuthScheme` managed configuration key, one of the administrator-set keys for third-party (3P) deployments. In that release, existing configurations kept working and simply logged the deprecation warning you're seeing.

The replacement is a different key, not a new value on the old one. Set `inferenceCredentialKind` to `"interactive"` in your managed configuration in place of `inferenceGatewayAuthScheme` with `"sso"`. The deprecation named only the `"sso"` value.